**Rollout plan: bringing existing classic projects under a `cost_code` tag**

*Scope.* A Claude Enterprise organization has many classic claude.ai projects (projects that bundle chats) and wants each labeled with a cost code. It will use project tags through the beta Admin API and the Python SDK, which supplies the `ce-project-tags-2026-10-09` header. An owner has already created the tag key `cost_code`, limited to predefined values.

*Phase 1: agree on the codes.* All members of the organization can see tag key names and values, so the codes must hold nothing sensitive. Each missing code goes onto the list by the tag key's ID:

```python
client.beta.organization.apps.project_tag_keys.values.create(
    "tkey_011CApj74oBi3YEPAowfXi4W",
    value="CC-2075",
)
```

*Phase 2: collect IDs.* Browser URLs are no help for classic projects, because the ID shown there isn't the `claude_proj_` ID that the requests take. The team uses a CSV export from claude.ai. The Analytics API and the Compliance API are the alternatives.

*Phase 3: record the starting state.*

```python
current = client.beta.organization.apps.projects.tags.retrieve(project_id)
print(current.tags)
```

An empty `{}` marks a project with no tags yet. Running the same read after each write confirms the change.

*Phase 4: tag everything, private projects included.* The Enterprise Admin API key can read and set tags on private projects, a wider reach than a person has, so those projects can go through the same script.

*Phase 5: set expectations.* Earlier usage won't move under the new codes, since a tag counts only from when it's set. Reports may lag a change by some hours. From now on, new projects get their tag before work starts.